**The lifetime of background processes under a pause**

Background processes are tied to a session's container or pod, and a pause request on a self-hosted Claude Managed Agents server doesn't end them directly. They go on until that container or pod ends. Where a worker runs outside any container or pod, they can last longer still and keep running after the worker itself has ended. The action that deals with them is stopping the sandbox.